Crossword clues are easier to pick from a shortlist, so a puzzle publisher's Python tool loops over `response.choices` and shows editors every entry. The developer pointed the OpenAI Python SDK at the Claude API to try `claude-opus-5-6`, and the shortlist now holds one clue.

That is how Anthropic's OpenAI SDK compatibility layer works. The layer lets OpenAI client code call Claude models for testing and comparison, and its `choices[]` array always has a length of 1. The request side matches: `n` must be exactly 1, and any other value returns a 400 error. A shortlist therefore takes one request per clue:

```python
import os
from openai import OpenAI

client = OpenAI(
    api_key=os.environ.get("ANTHROPIC_API_KEY"),
    base_url="https://api.anthropic.com/v1/",
)

clues = []
for _ in range(4):
    response = client.chat.completions.create(
        model="claude-opus-5-6",
        messages=[{"role": "user", "content": "Write a crossword clue for LANTERN."}],
    )
    clues.append(response.choices[0].message.content)
```